`max_tokens`, the request setting that caps output tokens, is one of two things examined in the output check of a code-based Claude API cost profile. The other is the length of visible responses. A reviewer reads the request-building code, notes the value assigned to `max_tokens`, and records how long the application's visible answers run.